`ANTHROPIC_VERTEX_BASE_URL` and `ANTHROPIC_BEDROCK_BASE_URL` are examples of variables that point Claude Code at a cloud provider gateway. Starting with v2.1.251, Claude Code forwarded such a gateway, exported in the dispatching shell with its auth-bypass flag, to the worker process of a background session (a conversation that runs without a terminal attached). The forwarding followed the same conditions as `ANTHROPIC_BASE_URL`. Earlier releases dropped the endpoint and flag from the session's environment, so a session backgrounded or dispatched from a shell authenticated only through that gateway failed every request.